**`claude_data_certified_queries_enabled`**

This Claude Compliance API boolean reports whether the organization can certify Claude Data queries and artifacts as trusted. Its admin setting is "Certified queries", under "Data". Before queries can be certified, an admin must also choose a plugin to store them. Claude can read the stored queries wherever that plugin is installed, even when the setting is false. The value is one of the effective organization settings returned by GET `/v1/compliance/organizations/{organization_id}/settings`.